Buyers reach a regional equipment supplier in different ways. Some type into the website, some call, some send long emails, and others answer only a message on their phone. The inside sales lead is comparing AI agent products and needs to know which of these routes each product covers.

For Spara, the answer appears in its Claude Marketplace listing. According to Spara, its agents talk directly to buyers across four channels: chat, phone, email, and text. Those four line up with the routes her buyers use: chat for website visitors, phone for callers, email for those who write at length, and text for those who prefer short messages. Spara's listing is at claude.com/marketplace/plugins/spara, where the plugin can be added through "Add to Claude."